**Briefing: Claude Startups member benefits, October 6, 2026**

Anthropic's Claude changelog published an entry on October 6, 2026, titled "Claude Startups expands member benefits." It announced that members of Claude Startups could now get a free year of the Claude Team plan, API credit, partner offers, and office hours. The changelog tagged the entry for two account types, Team and API. Three of the four benefits come with a stated quantity or dollar amount, and each of those three has its own limits.

**Claude Team plan.** Members can get one year of the Team plan at no cost, covering up to five Premium seats. Only companies that are new to Team are eligible for this free year.

**API credit.** Members can get $1,000 of credit for the first-party Claude API, provided through the Claude Console. Anthropic described the credit as one-time, so it is a single grant of $1,000 rather than a recurring amount.

**Claude Startup Stack.** The entry introduced the Claude Startup Stack as new. Through it, members can get discounts and credits from partners worth up to $45,000. That figure is a maximum, it combines discounts with credits, and the offers come from partners.

The Team seats and the API credit therefore apply to Claude itself, while the Startup Stack figure covers what partner companies offer to members.